**Q: Checking my memory: when an MCP tool returns a `resource_link`, I can leave off `name` and `description`, right?**

Right, both are optional. In the tool-design reference of the `build-mcp-server` skill, part of the `mcp-server-dev` plugin in anthropics/claude-plugins-official, the shape is written as follows, with a question mark on each optional field:

```
{ type: "resource_link", uri, name?, description? }
```

The `type` and `uri` fields carry no such mark. A `resource_link` is a pointer: the tool result holds the `uri` and not the content, and the client fetches the content later. That sets it apart from the embedded `resource` type, which inlines the full content in the result. The reference suggests linking for large payloads or when the client might not need the content.